A data engineer, Ines, asks Claude Code one question and watches it run tool after tool. She wants to see every trip to the model behind that single answer, leaving out subagents.

The event for this in a Claude Code mod is `turn.step`. It fires when Claude Code is about to send one request to the model, so a turn (everything Claude does for one prompt) with tool calls fires it several times. A hook, the mod's JavaScript handler, can read each request's token usage, send the request to a different model with `next({ ...e, model })`, or answer without calling the model. It runs for subagents' requests too, with `e.agentId` set, so Ines checks that field:

```javascript
on('turn.step', async function* ($, e, next) {
  if (!e.agentId) $.ui.log('model request in turn ' + e.turnId)
  return yield* next(e)
})
```

The hook is an async generator because the event streams.